An application that cares only about dreams in particular states, such as `pending`, can have the Claude API filter them instead of fetching all of them. Without a filter, the beta List Dreams endpoint (`GET /v1/dreams`) includes every status. The filter is the `statuses[]` query parameter, an array of `BetaDreamStatus`; add it once for each status wanted, and a dream matching any of them is kept.